Reliable, Maintainable and User-focused are the last three Marketplace Success principles in `marketplace-considerations.md`, a reference of the plugin-dev plugin's command-development skill. A reliable Claude Code slash command is tested thoroughly and handles edge cases. A maintainable one is versioned, updated regularly and supported. A user-focused one offers great UX (user experience) and is responsive to feedback.